# Four returns from a read in the pre-meeting skill, compared

The `/pre-meeting` skill in Anthropic's Claude for Financial Advisors plugin builds a client review prep doc by sending one `source-extract` subagent to each connected system. Each subagent performs a "read" and returns a filled block with a status. The skill tells Claude, the main agent, to treat the statuses differently.

| Return | Meaning | What Claude is told to do |
|---|---|---|
| `NOT CONNECTED` | The Connector Placeholder Convention case | Offer the manual fallback itself, since the subagent is not in the conversation with the advisor |
| `NOTHING FOUND` | The system was reached and searched, and holds nothing for the household | Write "Nothing found in [system] for [household] — searched [what the read reports it searched]" |
| `PARTIAL` | Some fields were not filled | Enter filled fields as returned, and mark each unfilled one "— pending [connector]" with the read's reason |
| `OK` with some errored calls | Some calls were answered and others failed | Enter filled fields as returned, never as pending |

`NOTHING FOUND` counts as an answer. A "— pending" marker would wrongly say data is still to come, and a candidate question would wrongly say that someone else turned up, so neither is used.

A `PARTIAL` block is never re-read. A read stops there only when continuing would take a write, which no read in this skill makes, or when every call returned an error, which a second attempt would only meet again.

In an `OK` block, a field marked "— not available ([connector] returned an error: …)" appears in the prep doc as "— pending [connector]" with the error quoted. The reasoning is that an error says nothing about what the connector holds.